Two additions set one advisor tool (beta) prompt apart from Anthropic's standard suggestion. The first steers the executor model toward the advisor model for design, architecture and risk questions. The second, labeled "Hard rule", requires a consult ahead of the first state-changing action. Combined with the usual timing and advice-handling guidance, merged into one block, they make up the alternative system prompt for Claude Haiku 4.5 on coding workloads.